**Picking a level for routine MCP log events**

When a Model Context Protocol (MCP) server logs that a deprecated feature was used, the fitting severity is `warning`, the level for warning conditions. A configuration change is normal but significant, which makes it a `notice`. Progress updates during an operation are general information and belong at `info`. Records of entering and leaving a function are detailed debugging information, logged at `debug`. These are the lower four levels of MCP Logging, a feature that protocol version `2026-07-28` deprecates.